# Refused or cut short: choosing a recovery tool in the Anthropic SDK for Rust

A response that ends without the result you wanted calls for different handling depending on the cause. The Anthropic SDK for Rust has separate beta tools for a refusal and for a limit.

**When the model refused.** Use `anthropic::beta::BetaRefusalFallbackMiddleware`, added in version 0.4.0 (2026-12-21). It handles calls made through `client.beta().messages()`, both streamed and non-streamed. On a refusal it sends the request to the next model in a list that you supply. The resulting message carries one `fallback` block per change of model, just as it would with the API's own `fallbacks` param. To keep later turns of a conversation on the model that accepted, pass a `BetaFallbackState` with `Call::extension`.

**When the response hit a limit.** The tool for this case is resumption, which version 0.5.0 (2026-12-22) added. Send the `resumption-2026-10-08` beta and enable `resumption`, and the stopped response can be continued.

**When the question is time on the server.** Set `server_timeout_minutes`, also from 0.5.0, to control how long the server works on a request.

**When the stop reason is unfamiliar.** The stop reason reports why a response ended. Version 0.4.0 added `schema_enforcement_failed` as a new one, so code that branches on stop reasons has another value to consider.

The 0.4.0 release that introduced the fallback middleware also added the models `claude-opus-5-6` and `claude-sonnet-5-6`, plus thinking titles in beta.